To have Claude Code spread a large job over many parallel subagents, a user has two options according to Anthropic's changelog of May 28, 2026. Switching on the setting named ultracode is one; asking Claude directly to create a workflow is the other. Both are routes into dynamic workflows, which that entry described as a research preview available on Max, Team, and Enterprise plans.